**Briefing: the Jedox plugin in the Claude marketplace**

Jedox has a listing among the plugins in the Claude marketplace, at claude.com/marketplace/plugins/jedox. The plugin connects Claude to Jedox, which is AI-driven software for FP&A and performance management. FP&A is short for financial planning and analysis.

**How the listing describes the product.** Under the name Jedox, the page carries the tagline "Adaptable AI-driven FP&A and performance management software." Its longer description invites the reader to "Connect to Jedox, the most adaptable AI-driven FP&A and performance management software." The phrase "the most adaptable" is the listing's own characterization of Jedox, and it should be attributed to the listing when it is repeated.

**How it is added.** An "Add to Claude" link appears on the page, and it opens in a new tab.

**What it provides.** Three tools are named under the heading "Tools":

- `create_trial`
- `gateway_status`
- `get_trial`

Two of these names, `create_trial` and `get_trial`, share the word "trial." The remaining one, `gateway_status`, is the only name that mentions a gateway. All three identifiers are written in lowercase, with two words joined by an underscore.